A retired machinist is writing a small app that has Claude explain woodworking plans to beginners. He learned every trade skill by doing it, and written guides put him to sleep. He would rather pick up the basics of instructing Claude by working through examples.

Anthropic allows for this: interactive learners can begin with its prompt engineering tutorials instead of the written guide. The example-filled one, which teaches the fundamentals, lives on GitHub at https://github.com/anthropics/prompt-eng-interactive-tutorial.

One caution goes with it. The tutorial was written for Claude 3 models, so where a lesson differs from Anthropic's "Prompting best practices" page, the page is the one to follow. That page also has the tuning guidance for Claude's latest models. If the repository feels like too much for a first evening, Anthropic offers a lighter-weight version of the tutorial as an interactive Google Sheets spreadsheet.